Every afternoon, Tomasz's Claude Code session on Bedrock stalls because his credentials have expired, and he runs a login script by hand to renew them. His colleague Inès has a different setup: an in-house tool prints her credentials, and she copies them over herself.

Claude Code can run each person's command for them, through two separate settings. Tomasz needs `awsAuthRefresh`, which refreshes expired Bedrock credentials in `.aws` using a command he supplies. Inès needs `awsCredentialExport`, which supplies Bedrock credentials as JSON from her own command.

The choice depends on what the command does: renewing the credentials in `.aws` calls for the first key, and producing credentials as JSON calls for the second. Either key is accepted in any settings file: user (`~/.claude/settings.json`), project (`.claude/settings.json`), local (`.claude/settings.local.json`), or the managed settings an organization deploys.